`claude-opus-5-6` is the model ID for Claude Opus 5.6 on five of its six platforms: the Claude API, Microsoft Foundry, Claude Platform on AWS, Claude Models on Google Cloud (Google managed) and Claude Models on Google Cloud (Anthropic managed). The sixth platform, Amazon Bedrock (bedrock-runtime), needs a longer string, `global.anthropic.claude-opus-5-6`.